A walkthrough tells a developer at a wedding-photography studio to click a button on the Claude Console's API keys page. He's building an album-caption writer, and on his screen the button isn't there. Reloading changes nothing.

When **Create key** is missing or disabled, or the Console says he doesn't have permission, the step to take on Claude Platform is asking an organization admin. An admin has three remedies for someone who can't create a Developer API key:

* Change his role to one that allows creating the key.
* Change the key creation settings, which admins can turn off on the Security page.
* Create a service account key for his workload.

It helps to tell the admin how the caption writer will run. A tool that only he runs calls for a personal key, while a shared or unattended job calls for a service account key.